**Knowing what happened after a deploy command returns**

An online language school connects Claude to its lesson-scheduling MCP server through a Claude Enterprise MCP tunnel on Kubernetes. Its deployment script pushes an edit, pauses for a few minutes and reports success, whether or not the new pods came up.

Two `kubectl` commands replace the pause. They are the same for Helm, Argo CD and `kubectl apply` installs, and they run in this order:

```bash
kubectl -n mcp-tunnel rollout status deployment/mcp-tunnel
kubectl -n mcp-tunnel get pods -l app.kubernetes.io/component=gateway
```

The first command watches the rollout of the deployment. The second lists the pods labeled `app.kubernetes.io/component=gateway`, so the team can confirm that no old pod is left and each new pod is Ready, which means connected to Anthropic. Installs with another install name substitute it for `mcp-tunnel`.